Priya runs a sales development team at a logistics software firm and wants a Monday summary of how her reps used their prospecting tool last week. Her team works in Common Room, so the manager-report skill fits. It belongs to the partner-built Common Room plugin in Anthropic's knowledge-work-plugins GitHub repository, which connects Claude to Common Room's MCP server.

The skill covers a weekly or monthly team snapshot, 1:1 prep for one rep, coaching flags, which plays the team worked, and trends. It can turn any list in the report into a segment, and it also serves admins reporting across teams. Priya can start by asking "how's my team doing".

If she then asks what pipeline, meetings or revenue came from that activity, manager-report points to a different skill, roi-attribution.